**Q: Setting up monitoring for the first time. What should trigger an alert when Claude loses earlier reasoning in production?**

Trigger on the first `prefix_binding_mismatch` entry in each conversation, and leave the total number of entries out of the rule. That entry means a `thinking` block no longer matches the conversation that produced it, on a Claude API model with preserved thinking such as Claude Sonnet 5.5. One edit to an earlier turn invalidates every thinking block after it, and the same stale block fails again on each later request that replays it. A raw count therefore overstates the damage. The first entry per conversation answers the useful questions: whether this conversation broke, and at which turn.